**Claude Desktop says my plugin "runs without its hooks" on my dev server and tells me to do something. What now?**

The message has the form `<plugin> runs without its hooks on <host>`, with your plugin's name and your SSH host filled in. It relates to Claude Desktop being able to leave a plugin's hooks behind when it copies the plugin to the remote machine, in which case those hooks don't run in the SSH session. When the message includes a step to take, carry out that step, and afterward start a new session so that the hooks run. Should your organization rely on the hook to block actions, ask your administrator to define it on the remote machine.